**`requires_action`: the accepted way to attach a system message**

`requires_action` is the stop reason that an idle Claude Managed Agents (beta) session reports while tool events are pending. You can still add system-level context in this state. Put the `system.message` event in the same request as a tool result event, positioned after it. Sessions with async tools, where the agent calls its tools from scripts that it writes, can also accept a `user.message` followed by a `system.message`. The agent's primary model must support system messages in either case.